Status 400 is the Claude API's response to a request that combines Linked billing with billable code execution features. Linked billing, a beta feature of Claude Platform OAuth, charges a request to a customer's own Claude organization. The Messages API (`/v1/messages`) can normally bill a customer this way, but billable code execution is its exception. The request is refused when both conditions hold: it bills a customer, and it uses a billable code execution feature.